`flatMeetings` is the array that the Zoom plugin for Claude's usage reporting guide builds before writing a CSV of Zoom meetings. Each meeting is reduced to nine fields. Seven are copied under their own names, `duration_minutes` takes its value from the meeting's `duration`, and `has_recording` is turned into the string `'yes'` or `'no'`.

```javascript
const flatMeetings = meetings.map(m => ({
  id: m.id,
  uuid: m.uuid,
  topic: m.topic,
  start_time: m.start_time,
  end_time: m.end_time,
  duration_minutes: m.duration,
  participants_count: m.participants_count,
  host_email: m.host_email,
  has_recording: m.has_recording ? 'yes' : 'no'
}));
```